Instructions that a Claude Agent SDK project spreads between a hierarchy of `CLAUDE.md` files and `system_prompt` (`systemPrompt` in TypeScript) end up in one string after a move to Claude Managed Agents (beta). You set that string on the agent, under the name `system`. Ruby spells the field `system_`, while C# and Go use `System`. The Python argument changes like this:

```python
# Agent SDK, in ClaudeAgentOptions(...)
system_prompt="You are a concise weather assistant."

# Managed Agents, in client.beta.agents.create(...)
system="You are a concise weather assistant."
```